**Blocking a connector from the command line with no request body**

To block a directory connector for a Claude Enterprise organization from a shell, no JSON payload is sent. The URL names the connector, `Content-Length: 0` marks the body as empty, and the remaining headers give the API version, the required beta value and the Admin API key:

```bash
curl https://api.anthropic.com/v1/organizations/connector_request_blocks/$DIRECTORY_CONNECTOR_ID -X POST \
    -H 'Content-Length: 0' \
    -H 'anthropic-version: 2026-10-21' \
    -H 'anthropic-beta: ce-connectors-2026-09-16' \
    -H "Authorization: Bearer $ANTHROPIC_API_KEY"
```

This command calls the Claude API's Set Connector Request Block endpoint, part of the beta Connectors API.